Wanting shorter-lived credentials for a pottery studio's glaze-recipe assistant on Azure Kubernetes Service (AKS), a developer hunts for "the expiry setting" and finds two. With Entra Workload Identity, the pod trades a Microsoft Entra token for an Anthropic access token through the Claude API's Workload Identity Federation, and each token has its own setting.

- `max_jwt_lifetime_seconds` sits on the federation issuer, the record for the Entra tenant. It caps the span from `iat` to `exp` that an incoming Entra token may have.
- `token_lifetime_seconds` sits on the federation rule, which matches the token's claims. It decides how long the returned Anthropic access token lasts, for example `600`.

The credential used to call Claude is the Anthropic access token, so the rule's `token_lifetime_seconds` is the field to edit. It has no effect on the Entra token, and the Anthropic SDK refreshes the access token for the workload.